`/desktop` is a Claude Code command that continues the current session in the Claude Code Desktop app. Its alias is `/app`, so either name works. The command has requirements: it depends on a supported platform and a supported sign-in, and those come with their own minimum versions. It takes no arguments.

```
/desktop
```